**I'm pretty new to AWS and want to get Claude apps gateway running there. Is there a step-by-step guide, and do I really have to type every step by hand?**

There is a guide, and it has been scripted. The walkthrough for deploying Claude apps gateway on AWS is at https://code.claude.com/docs/en/claude-apps-gateway-on-aws. In the anthropics/claude-code repository, the `examples/gateway/aws` directory includes `setup.sh`, which scripts that walkthrough from beginning to end using the `aws` CLI, the AWS command-line tool. The script belongs to a set of reference files that use Amazon Bedrock as the upstream and are provided as a working example rather than a supported production deployment, so adapt it to your environment.